Token-based continuation of a paused server tool turn applies to some Claude API requests. The ordinary approach to `pause_turn` passes the paused response back as-is, but a request with a particular beta feature enabled continues it with the response's resumption token, and leaving the token out while the feature is enabled can produce a 400 error. That beta feature is Resumable Messages.